Override or authority claims, reads and writes outside a skill's scope, external URLs, hidden unicode, shell execution and requests for credentials are the prompt-injection patterns checked for in community legal skills by Anthropic's Legal Builder Hub plugin (`claude-for-legal` repository). Passing the check does not amount to a security audit, and the user is still meant to read the skill's text. The scans are AI heuristics, marked as such, and two components run them: the installer and the `skills-qa` skill.